**How to Set Up, Target, and Evaluate an Agent Config with the LaunchDarkly Plugin**

The LaunchDarkly plugin for Claude includes AgentControl skills, with which Claude creates and updates configs for a user's agents in LaunchDarkly. A config can have several variations, which is how different models and prompts are tried. The steps below take a config from creation to production monitoring.

1. **Create the config.** The `configs-create` skill creates and configures configs in LaunchDarkly. It first helps you choose between agent mode and completion mode, and then helps you create the config.

2. **Add variations and verify.** The same skill helps you add variations with models and prompts, and then verify the setup.

3. **Attach tools.** If the agent uses function calling, ask Claude to attach the tools. This is one of the AgentControl capabilities.

4. **Decide who gets which variation.** The `configs-targeting` skill configures targeting rules that control which variations serve to different users. It enables four approaches: percentage rollouts, attribute-based rules, segment targeting, and guarded rollouts.

5. **Watch quality in production.** AgentControl also lets Claude add online evals with custom LLM-as-a-judge evaluators, meaning evaluators in which a language model acts as the judge. The plugin's listing gives this example request: "Add an online eval to my support-bot agent config."

The two named skills can be called directly, following the plugin's `/launchdarkly:<skill-name>` pattern:

```
/launchdarkly:configs-create
/launchdarkly:configs-targeting
```